`part_revision` is typed as string or null in the claude-for-manufacturing plugin's supplier-caused flag contract, yet it is required for sourcing even though it is nullable elsewhere. The consuming skill, `supplier-quote-request`, hard stops on a revision mismatch between the document library and the ERP item master, because sending a supplier the wrong revision is the classic and expensive error that it exists to prevent. A flag with no revision cannot clear that check, so it blocks rather than degrading (proceeding with a stated limitation).

```yaml
part_number: PN-4471-B
part_revision: "B"
```